Mount `https://github.com/org/frontend` in a Claude Managed Agents session (beta) with no directory specified, and the files appear at `/workspace/frontend`, following the default pattern `/workspace/<repo-name>`. A different location is possible, provided it is a directory under `/workspace`. C# and Go developers set it with `MountPath`, Java and PHP developers with `mountPath`, and Python developers with the `mount_path` key of the `github_repository` resource.

```python
{
    "type": "github_repository",
    "url": "https://github.com/org/frontend",
    "mount_path": "/workspace/web",
}
```